When one thing a user wants done takes calls to several APIs, the agent should still get a single tool for it rather than a separate tool for each API. The specification for that tool then lists every API it wraps, ordered as the calls are made. This way of sizing tools by user goal comes from Anthropic's single-agent-loop-kit, a GitHub starter kit for folding subagents into one agent loop, and is written into its template `skill/templates/tool_spec.md`.